Faster responses, unchanged quality and a much smaller bill came together in Anthropic's tests of one Claude API feature. A research agent's cost dropped 4.8- to 7.2-fold, and a small triage agent's by 83% to 86%. The feature is prompt caching, which leads the order of levers to try. What follows depends on pauses: staying on the 5-minute default was 54% more expensive when every tenth turn followed a pause, yet roughly equal when every twentieth did. The alternative in that comparison is the 1-hour cache duration.